During storms, a utility's outage chatbot gets close to its limit for sending messages to Claude. As a precaution, the on-call engineer added a switch that turns off the step measuring each prompt, assuming every measurement uses up a reply slot.

The switch frees nothing. The measuring step calls Claude's token counting endpoint, `/v1/messages/count_tokens`, which estimates input tokens before sending. Token counting and message creation have separate, independent rate limits. Counting calls leave the message creation allowance untouched, and a surge of created messages leaves the counting allowance untouched too.

The engineer can remove the switch and track the two kinds of traffic separately. Counting is free but has a ceiling of its own, based on usage tier: 5,000 requests per minute on Start, 10,000 on Build and 20,000 on Scale.